**People in our Claude Enterprise org keep asking for more usage, and I'd love to triage those asks in an internal tool. Is there any API for that?**

Yes. The Spend Limits API has a resource called spend limit increase requests, with four endpoints:

```
GET  /v1/organizations/spend_limit_increase_requests
GET  /v1/organizations/spend_limit_increase_requests/{id}
POST /v1/organizations/spend_limit_increase_requests/{id}/approve
POST /v1/organizations/spend_limit_increase_requests/{id}/deny
```

The first lists members' requests for a higher spend limit along with the context you need to decide, and the second fetches a single request by ID. The two `POST` routes approve or deny a request. Members file requests themselves by clicking **Request more usage** in claude.ai; the API doesn't create them. Your tool's Enterprise Admin API key needs `read:spend_limits` to list and `write:spend_limits` to approve or deny.